**I ran across `/v1/dreams` in the Claude API beta and have no idea what a "dream" is. What happens when I POST to it?**

A POST to `/v1/dreams` is Create a Dream. It starts a job that uses past sessions to produce a reorganized version of a memory store. The job is asynchronous, so the call gives you back the dream, and you poll that dream for the result.

For the polling, use Get a Dream, a GET on `/v1/dreams/{dream_id}`, which lets you check the dream's status and its output memory store.